Why would `helm upgrade` reject configuration that worked last month? A developer behind a grant-writing assistant hits this failure after carrying the cluster's settings over to a newer server package unchanged.

When self-hosted Claude Managed Agents on Kubernetes is upgraded to 0.20.0, the Helm values files need one addition. The developer copies the server values file, `cma-server-values.yaml`, and each sandbox values file, such as `cma-values.yaml`, into the top directory of the new archive. Every one of those copies then gets this line:

```yaml
release: 0.20.0
```

The key sits at the top level of the file, not nested under another key. Without it, `helm upgrade` fails. A deployment with several sandbox values files has to add the line to each of them as well as to the server's file.